MCP servers sometimes pause mid-task to ask the user for input, and Claude Code's default response is an interactive dialog. To answer such requests from a script with no dialog at all, register a hook on the `Elicitation` event. Put the MCP server's name in the matcher, since that is the value this event matches on; a matcher of `my-mcp-server`, for instance, selects requests from the server with that name.